At a small dental supply distributor, the office manager inherited a spreadsheet with a monthly sales figure, and nobody remembers which system it was copied from. She wants her new reports to avoid that problem.

The report-builder skill in Anthropic's Small Business plugin requires every metric to name its source. In the skill's report spec, the written definition saved for each report, a metric occupies one line in this pattern:

```
<name>  =  <formula>  [source]
```

One of the skill's own examples reads:

```
Sales          =  sum of invoice totals, excluding tax   [QuickBooks]
```

The name comes first, then the formula, then the origin of the data in square brackets. The skill's reason is practical: a metric without a source is a metric that nobody can reproduce next month.